**A teammate told me the Oracle AI Data Platform agent for Claude Code reaches into version control and machine learning work too, beyond SQL and pipelines. Is she right?**

She is. The Oracle AI Data Platform Workbench Engineer Agent, Oracle's 37-skill plugin for Claude Code, also covers native Git, bundles, and MLOps/MLflow. Its listing in the Claude plugin marketplace adds these after the governance features, with the words "plus native Git, bundles, and MLOps/MLflow". Git is the version control part of what she described, and MLOps (machine learning operations) with MLflow is the machine learning part. Bundles are the third item on that list.